Narrowing a GitHub Actions issuer down to main-branch deploys of `my-org/my-repo` can be done with two conditions in one Workload Identity Federation (WIF) rule on Claude Platform. One names the repository and branch as a prefix of the JWT subject, and the other gives the expected `repository_owner` claim. JWTs that meet them mint tokens acting as the rule's target service account. The keys are `subject_prefix` and `claims`, and both belong in the rule's `match` object, shown here as a Python dictionary:

```python
match = {
    "subject_prefix": "repo:my-org/my-repo:ref:refs/heads/main",
    "claims": {"repository_owner": "my-org"},
}
```